**Q: I handle regulatory work for a device sponsor. Once we evaluate an unanticipated adverse device effect, who gets the results, and does the clock start when our evaluation ends?**

The clock starts earlier, when the sponsor first receives notice of the effect. The NIH/FDA protocol template in Anthropic's clinical-trial-protocol skill cites 21 CFR 812.150(b)(1) in its device-protocol example text: a sponsor who conducts an evaluation of an unanticipated adverse device effect under 812.46(b) must report the results within 10 working days of that first notice. The recipients are the Food and Drug Administration (FDA), all reviewing Institutional Review Boards, and participating investigators. Afterward, the sponsor must submit any additional reports about the effect that the FDA requests.